A chief medical officer is asked to approve an AI coach for a wellness program, and she notices two separate worries: patients may not open up to it, and her clinicians may refuse to put it in front of them. The Wondr Health case study describes the same split. It calls trust the hardest problem in building Wonda, Wondr's Claude-powered coaching layer, and names two fronts. End users would have to trust Wonda in sensitive conversations, and Wondr's clinical team had to trust it enough to let participants use it. Each front got a different answer. The persona and safety design addressed the users' side; that design includes a parallel safety subagent that monitors every conversation turn and escalates to human coaches. The evaluation process earned the clinical team's trust.